Before a weekend hackathon, a team lead wants a checklist of what each laptop needs to run a demo finance chatbot. The CopilotKit finance assistant quickstart, from the anthropics/claude-quickstarts repository, asks for these tools and credentials:

- Node 22 or newer.
- The `ant` CLI, version 2.0 or later. This command-line tool provisions the agent.
- Anthropic API credentials with the Managed Agents beta.

The CLI installs with Homebrew:

```sh
brew install anthropics/tap/ant
```

Credentials can take either of two forms: `ANTHROPIC_API_KEY` exported in the shell, or a profile created with `ant auth login`. The SDK and the CLI find both on their own, so teammates can pick whichever they prefer. The quickstart also requires an organization with 30-day data retention.